**429 Too Many Requests in the Zoom REST API**

HTTP 429 is the status Zoom returns when a rate limit is exceeded. The REST API common-errors reference in the partner-built Zoom plugin for Claude shows this body for it:

```json
{
  "code": 200,
  "message": "You have reached the maximum per-second rate limit for this API."
}
```

The `200` here is Zoom's error code in the body, while the HTTP status is 429. The solution the reference gives is exponential backoff, meaning retries separated by waits that grow exponentially.